**Q: Which review rules can a supervisor adjust in a legal-clinic guide? I'd like students to send appointment letters on their own.**

That one is adjustable. In the review-gate table of the `build-guide` skill (legal-clinic plugin, anthropics/claude-for-legal), the routine gates are configurable. Routine client letters, meaning appointment, document request or brief status letters, can be supervisor-reviewed or sent directly by the student. For an intake summary, there are three choices: the student writes it and the supervisor reviews at case rounds, the supervisor reviews it before the client sees it, or the student keeps it. An internal memo can be supervisor-reviewed or kept by the student. The student works directly from the research-start roadmap.